**Q: We have no MES integration, just nightly reports dropped on a share. Am I right that Claude for Manufacturing can build on those?**

Yes. Step 3 of the plugin's `onboarding` skill says the data foundation is not "connect to the MES" (the manufacturing execution system) but a folder where the plant's existing scheduled exports already land. The skill tells Claude to list what is in that folder, infer what each file is from its headers, and have you confirm each one. It also records the refresh cadence and coverage window for every file. The inference alone is never accepted, because a file identified wrong is worse than one left unidentified: the wrongly identified file will be joined with your other data.